At a ski resort booking company, a developer is finishing a thin client library for an agent that splits lift-schedule checks among many other agents. He wants each wrapper's comment to repeat the platform's data handling status, and he needs to know which URLs that status covers.

His agent uses dynamic workflows, the beta feature of Claude Managed Agents that lets an agent write a program to run many agents and combine their results. Three endpoints are listed as applicable for its data handling:

```
/v1/agents
/v1/sessions
/v1/environments
```

One comment works for all three. They are not eligible for HIPAA, a status that covers all Managed Agents sub-features. They are also not eligible for zero data retention (ZDR), except for self-hosted Managed Agents under Legacy ZDR. Sessions are stateful resources, and transcripts persist until you delete them.